No error appears, yet the undocumented parameter you added never reached the Claude API. In the Anthropic TypeScript SDK, that silent loss happens when the request is a `DELETE`, or when the method has neither query nor body parameters to begin with. Retrieving a message batch is such a method. Move the value out of the parameters and into the final argument:

```typescript
client.messages.batches.retrieve(id, {}, { query: { baz: "value" } });
```

That argument holds the request options `query` and `body`, each of which replaces what the method would have sent in that position.